**The Scheduled page in Claude**

**Scheduled** is the place in Claude where you manage scheduled tasks, the jobs Claude runs for you on a cadence or on demand. Select **Scheduled** in the left sidebar or under **Explore** to open it. You can also go straight to claude.ai/scheduled-task. The page lets you view, edit, pause, resume, run, and delete tasks. Scheduled tasks are part of every paid Claude plan: Pro, Max, Ultra, Team, and Enterprise.